**Finding tool arguments and the event name in Python hooks**

A Python hook that inspects a pending tool call in the Claude Agent SDK needs to know what arguments the tool was given and, when building a response, which event fired. In a `PreToolUse` callback, the arguments are found under the `"tool_input"` key and the event name under the `"hook_event_name"` key, both on the callback's `input_data` parameter.

```python
file_path = input_data["tool_input"].get("file_path", "")
file_name = file_path.split("/")[-1]
hook_event = input_data["hook_event_name"]
```